**Q: ClaudeForFoundationModels: MIT, or some proprietary Anthropic license?**

Neither. Claude for Foundation Models, the Swift package that lets you use Claude through Apple's Foundation Models framework, is released under the Apache 2.0 license, and its code is on GitHub at https://github.com/anthropics/ClaudeForFoundationModels. The license applies to the package. Calls to Claude are still paid: requests go from your app to the Claude API and are billed to your Anthropic account at standard API pricing, so your organization needs an available credit balance or an active billing method. The package is in beta, and its APIs might change during that period.